The endpoint `$MODAL_URL/sessions/{session_id}/messages` is where a client talks to Anthropic's claude-cookbooks research agent once it is deployed on Modal. It takes a POST with the headers `Authorization: Bearer $MODAL_TOKEN` and `Content-Type: application/json`, plus a JSON body containing a `prompt` field. Here `$MODAL_URL` and `$MODAL_TOKEN` hold the URL and token printed by the deploy script. The cookbook's example:

```bash
curl -N -X POST "$MODAL_URL/sessions/demo-1/messages" \
  -H "Authorization: Bearer $MODAL_TOKEN" \
  -H 'Content-Type: application/json' \
  -d '{"prompt":"What are the latest AI agent trends?"}'
```